Fatima's pull request adds a job that calls Claude through a script she wrote, and all the automated checks are green. She asks whether that proves the job is hardened properly.

Not necessarily. In the GitHub repository anthropics/claude-agent-sdk-typescript, the check `.github/workflows/workflow-hardening.yml` looks at jobs that run the Claude Code action or mention `ANTHROPIC_FEDERATION_RULE_ID`. It fails when such a job breaks the egress-firewall runner protection (`runs-on: ubuntu-24.04-firewall`) or the auto permission mode protection (`--permission-mode auto` in `claude_args`). The repository's `CLAUDE.md` warns that the check cannot see a job that calls Claude another way, so new workflows need checking by hand too. If Fatima's job neither runs the action nor mentions that variable, a pass says nothing about it, and she should inspect it herself.